**Principles of slash command documentation**

A Claude Code slash command is a Markdown file with optional YAML frontmatter. The command-development skill, shipped in the plugin-dev plugin of anthropics/claude-plugins-official, argues that well-documented commands become self-service, which reduces the support burden and improves the user experience. It backs that claim with guidance on what to write, where to put it and how to phrase it.

Five principles govern the content. The first is to write for your future self, on the assumption that you will forget details. The second places examples before explanations, summarised as "Show, then tell". Progressive disclosure, the third, means giving basic information first while keeping the details available. The fourth is to keep documentation current by updating it whenever the code changes. The fifth is to test the docs by verifying that the examples actually work.

Placement is divided among four locations. Core usage, examples and inline explanations live in the command file. Installation, configuration and troubleshooting are the README's job. Detailed guides, tutorials and API reference go into separate docs, while comments hold implementation details intended for maintainers.

On style, the skill wants prose that is clear and concise and that keeps its terminology consistent from start to finish. It favours the active voice, giving "Run the command" as the form to use and "The command can be run" as the form to avoid. Headings, lists and code blocks supply the formatting. Accessibility, in the skill's sense, comes from assuming that the reader is a beginner.